A geology group needs Claude's help processing survey data on desktop machines. Fatima, an Owner of their Enterprise organization, is keeping **Chat and Cowork unified** off and has confirmed that Cowork is on, along with **Local tasks** and **Allow local MCP servers** where they appear.

She sets up Claude Science (beta), Claude's research tools, in Cowork only:

1. She selects **Set up** in **Organization settings > Claude Science**. If asked where members will use it, she selects **In Cowork only**, then **Continue**.
2. Afterward she checks that **Members' computers** is on. Custom roles also need **Local code execution**.
3. Members add **Claude Science** from **Plugins** or **Customize** in the sidebar, unless she installed it for them.
4. Members start a Cowork task on their computer in the Claude desktop app, version 19.28495.1 or later.

HIPAA compliance, or a customer-managed encryption key for only some workspaces, rules out this option.